Commands to a smart-thermostat app are tiny, often just "warmer, please", so its developer cares about the fixed tokens attached to every request that lets Claude adjust the temperature. Which models keep that floor lowest?

The fixed part is the tool use system prompt that the Claude API includes whenever `tools` is used. The smallest listed count is 285 tokens, shared by Claude Opus 5.6 and Claude Sonnet 5.6 when `tool_choice` is `auto` (the default, where Claude decides whether to call) or `none`. Claude Opus 5.5 and Claude Sonnet 5.5 need one more, at 286. Anthropic's tool use pricing table gives no `any` or `tool` count for these four models, so the developer should not fill that gap with another model's figure. The thermostat tool's definition and the call and result blocks are extra, and the final cost also depends on each model's per-token price.